"Did the summary leave anything out?" is the question facing a developer whose due-diligence tool sends acquisition contracts to Claude through the Claude API. The firm's attorneys have already written model summaries for a batch of contracts. At present an intern lays each generated summary beside the attorney's version and ticks off the points that appear in both.

ROUGE scores put a number on that comparison. ROUGE measures the overlap between a generated summary and a reference summary created by an expert. Its main focus is recall, meaning how much of the reference shows up in the generated text, which makes it useful for evaluating content coverage.

The developer treats the attorneys' summaries as references, generates a summary for each matching contract, and computes ROUGE for every pair. Those scores then become one metric in the empirical evaluation used to optimize the prompt before production.